**Q: We're a mixed group: a privacy lawyer, a product lawyer, our GC and someone who handles vendor contracts. I'm assuming the `ai-governance-legal` plugin is meant for all of us and not only for a dedicated AI specialist. Is that right?**

That's right. The AI Governance Plugin in Anthropic's claude-for-legal repository names four roles, each with its primary workflows:

- **Privacy counsel or AI governance counsel:** impact assessments, vendor AI review and regulatory gap analysis.
- **Product counsel:** use case triage and launch review with an AI component.
- **GC (general counsel) or legal ops:** AI policy governance, escalation and board-level issues.
- **Procurement or legal:** vendor AI contract review.

Each person in your group matches one of those roles.